Section 8.1, Efficacy Assessments, of the FDA clinical protocol template in the anthropics/healthcare clinical-trial-protocol skill asks writers to specify laboratory methods that provide for appropriate longitudinal and cross-sectional comparison. Its examples are a consistent laboratory method throughout the study and a single, central laboratory for multi-site studies. Compliance with the Clinical Laboratory Improvement Amendments (CLIA) of 1988 should be addressed; if compliance is not required, a brief discussion explains why. The protocol should also say whether any laboratory tests, such as diagnostics, are being developed concurrently or are commercially available.